**`with_server.py` arguments for a single server**

`with_server.py`, the server-lifecycle helper in Anthropic's webapp-testing skill, takes a `--server` command and a `--port`, followed by `--` and the command to run. The skill's single-server example looks like this:

```bash
python scripts/with_server.py --server "npm run dev" --port 5173 -- python your_automation.py
```

Here `npm run dev` is the server command, 5173 is the port, and `python your_automation.py` is the automation command placed after the separator.